**Q:** Capacity planning question. The fallback happens inside one API call, so I assume it all draws on my primary model's rate limit. Right?

**A:** No. With server-side fallback (beta, Claude Messages API), where the API retries a refused request on another model, every attempt counts against the rate limits of the model that ran it. A request to `claude-opus-5-5` that falls back to `claude-opus-5` uses Claude Opus 5.5 limits for the declined attempt and Claude Opus 5 limits for the retry.

That matters because a fallback model with no room can't rescue the request: you get the refusal. Estimate how many refusals you expect and size the fallback model's limits for that number. A rate limit on the first model is a separate case, and it comes back as usual, with no fallback.